Nikolai Horvat built a small tool that feeds messages to Claude Code as a stream of JSON. He noticed a pause of up to two seconds before the first reply and suspected it came from slow tool servers.

His tool starts sessions with this flag:

```bash
claude --input-format stream-json
```

Claude Code 2.1.274 improved startup for these sessions. Previously the first turn waited up to 2 seconds for MCP servers (external servers supplying tools) that were still connecting. Now it skips that wait for servers whose tools are deferred by tool search. Those tools are not lost: they arrive on a later turn.

The change covers only still-connecting servers whose tools tool search defers, so Nikolai should expect such tools to be missing on turn one and available afterward.